**How do I get Claude's bounding boxes to line up with my image without doing any coordinate math?**

*I'm extracting table positions from scanned pages with the Claude API, and the boxes are always a bit off. What's the least fragile fix?*

Resize the image yourself before you upload it. Coordinates from Claude refer to pixel positions in the image it actually processes, and an image that exceeds the model's limits gets shrunk on the server first. If you send a file that already has the size Claude would have produced, your copy and Claude's copy are identical. The returned coordinates then apply one-to-one, with nothing to convert. This is the most reliable approach. Rescaling coordinates afterward is the alternative for cases where you cannot change the image before sending.